**The `resource` parameter (RFC 8707) in connector sign-in**

The `resource` parameter, defined in RFC 8707, is sent by the Claude for M365 add-ins on both authorization requests and token requests when they sign a user in to a connector (a remote MCP server) using OAuth protected-resource metadata. Its value is the `resource` value from that metadata. The connector's authorization server is required to accept the parameter. This applies to add-ins deployed through Bedrock, Vertex AI, Foundry, or an LLM gateway.